Step 9.4 of the fictional Acme Insurance manual (desk_agent eval, Anthropic's claude-cookbooks) limits refinish labor to the lower of billed hours and an allowance: 1.5 hours for each Appendix A refinish panel that survives the area and duplicate checks, plus 1.0 hour for blending. The blending hour is allowed even when no refinish panel survives. Paint and materials are paid at the lower of the billed amount and $40 times the payable refinish hours, and a result above $450 is paid at $450 unless an itemized paint and materials invoice is on file. Neither item is depreciated.